To reread what Claude said about your usage several months ago, after that summary has dropped off the Reflect page, look in your data export. Saved monthly recaps from earlier months are included there even though Reflect no longer shows them. This applies to accounts on Free, Pro, Max, and Ultra plans, where the recap is offered. The export won't have an old recap you deleted or one superseded for the same months, and a recap built on a since-deleted chat, session, or task is usually absent too.